A developer at a small training company has been asked to put live Zoom calls inside the firm's Windows desktop program. She works with Claude and wants to know where it can find guidance written for that platform.

That guidance is the zoom-meeting-sdk-windows skill. It belongs to the partner-built Zoom plugin, a Claude plugin for planning, building and debugging Zoom integrations, in Anthropic's knowledge-work-plugins repository on GitHub. The file is at this path:

```
partner-built/zoom-plugin/skills/meeting-sdk/windows/SKILL.md
```

The skill covers the Zoom Meeting SDK for Windows, a native C++ SDK. Its scope includes SDK architecture patterns and Windows message loop handling, and it links to separate guides on both subjects. To use it, she installs the `partner-built/zoom-plugin` directory as a local Claude plugin, whose manifest is `.claude-plugin/plugin.json`.